**Is "cancelled" enough as the content when I abort a slow tool?**

*I kill long jobs sometimes. I planned to send `status: "failed"` with just the word "cancelled". This is async tools on the Claude Messages API.*

Use three parts, in this order. Begin the `content` with whatever identifies the work, such as the job ID. Follow it with any output that you haven't sent yet. Finish with the sentence `This tool call was stopped before it finished. Its outcome is unknown.`

```json
{
  "type": "tool_result",
  "tool_use_id": "toolu_01",
  "content": "Job 12: FAILED test_login. This tool call was stopped before it finished. Its outcome is unknown.",
  "status": "failed"
}
```

The `tool_use_id` is that of the call you're ending. Write this result only when you can no longer send the call's real outcome.